**Q: I unpacked a .docx and got a folder full of files. Which ones hold the body text, the comments and the images?**

The docx skill in Anthropic's claude-agent-sdk-demos repository lists three key locations inside an unpacked Word file:

- `word/document.xml` holds the main document contents.
- `word/comments.xml` holds the comments that are referenced in document.xml.
- `word/media/` holds embedded images and media files.

Comments therefore have their own file, separate from the body that refers to them, and pictures sit in their own directory. These paths appear after the .docx, which is essentially a ZIP archive, has been unpacked. The skill does that with `python ooxml/scripts/unpack.py <office_file> <output_directory>`.